"Set up for your org" is the button an Owner clicks to begin configuring Claude enterprise search on a Team or Enterprise plan. It appears after clicking "Ask Your Org" in the menu on the left of the screen, alongside "Disable", which turns the project off for the team. Setup then prompts the Owner to connect tools. A connector must be chosen for both Documents and Chat. Email is recommended but optional. Only enabled connectors will be available in the enterprise search project.